The marketing director agent is the supervisor in a hypothetical marketing agency example that Anthropic's guide "Building Effective AI Agents" uses to illustrate a hierarchical multi-agent workflow. It analyzes a client's campaign brief and creates an execution plan, then assigns tasks to four specialists: a market research agent, a creative design agent, a copywriting agent and a media planning agent. Afterward it synthesizes their outputs, resolves any conflicts between their recommendations and prepares the integrated campaign proposal.